Compaction, in beta on the Claude API, summarizes a conversation, and on Claude Opus 5.6 that summary needs space under `max_tokens` (`maxTokens` in Java and PHP, `MaxTokens` in C# and Go). The floor is 16,000. When effort, the main control for how much the model thinks, is `xhigh` or `max`, the floor rises to 64,000 and the response should be streamed. Anthropic's testing found longer summaries from Claude Opus 5.6 than from Claude Opus 5.5, and a limit of 4,096 frequently produced none at all for a long conversation.